`eventId` is one field of each event occurrence delivered by MCP Events, a Beta extension of the Model Context Protocol. An occurrence has the shape `{eventId, name, timestamp, data, cursor}`. The `eventId` value stays stable for a given upstream event, so a repeated delivery of that event carries the same identifier. Clients should use it as the key for deduplication: within a subscription, an occurrence whose `eventId` has already been seen is a duplicate and can be discarded.